When an alert fires, on-call engineer Mei opens Claude Code by hand to start investigating. She wants the alerting tool to start that work itself.

An API trigger on a Claude Code cloud scheduled task does this (research preview, so the API surface may change; Pro, Max, Ultra, Team and Enterprise plans). It gives the task a dedicated HTTP endpoint. A POST with the task's token in the `Authorization: Bearer` header starts a new session and returns a session URL. Deploy pipelines, internal tools and anything else that can make an authenticated HTTP request can call it too. The task ID and token below are placeholders for her own:

```bash
curl -X POST https://api.anthropic.com/v1/claude_code/routines/trig_01ABCDEFGHJKLMNOPQRSTUVW/fire \
  -H "Authorization: Bearer sk-ant-oat01-xxxxx" \
  -H "anthropic-beta: experimental-cc-routine-2026-04-01" \
  -H "anthropic-version: 2023-06-01" \
  -H "Content-Type: application/json" \
  -d '{"text": "Sentry alert SEN-4521 fired in prod. Stack trace attached."}'
```

Claude acts on `text` only if the saved prompt tells it to.